**We build our Java client with `AnthropicOkHttpClient.builder()`. What changes when Claude traffic has to go through Amazon Bedrock?**

Add a `backend` call to the builder. With `BedrockBackend.fromEnv()`, the resulting `AnthropicClient` calls Amazon Bedrock using the default AWS credential provider chain. The class is `com.anthropic.bedrock.backends.BedrockBackend`.

```java
AnthropicClient client = AnthropicOkHttpClient.builder()
    .backend(BedrockBackend.fromEnv())
    .build();

Message message = client
    .messages()
    .create(
        MessageCreateParams.builder()
            .model("global.anthropic.claude-opus-4-6-v1")
            .maxTokens(256)
            .addUserMessage("Hello, world")
            .build()
    );

IO.println(message.content());
```

The model string is a Bedrock inference profile ID, here for Claude Opus 4.6, and `message.content()` returns the reply. For models numbered 4.6 or lower, pin the last major SDK version before API version `2026-10-21`. The latest SDK sends that version by default, and these models can answer it with a 400 error on Bedrock.